Priya builds internal tools for a chain of language schools. She wants her scheduling app to react on its own whenever something happens in Zoom, and she has already settled on an event-driven design. She now needs the implementation details.

The partner-built Zoom plugin for Claude, kept in Anthropic's GitHub repository anthropics/knowledge-work-plugins, includes a skill for this stage: `setup-zoom-webhooks`, also written `/setup-zoom-webhooks`. It is a reference skill for Zoom webhooks, meaning Zoom events delivered over HTTP to an endpoint she runs. Its description says to use it after routing to an event-driven workflow, when implementing any of five things: subscriptions, signature verification, delivery handling, retries or event-type selection. Priya's routing decision is made, so the skill fits her next tasks of choosing event types and verifying the requests that arrive.